A ticket lands with the developer at a ski resort: the organization owner wants "How Claude participates" changed for the lift-operations Slack channel. The developer searches her code for that phrase and finds nothing.

The owner is quoting a label from claude.ai. An organization owner changes the same six settings that the Claude Tag API (beta, Claude Enterprise organizations only) exposes, at **Organization settings > Claude Tag**, where a channel's page uses its own names:

| Label in claude.ai | API setting |
| --- | --- |
| How Claude participates | `reply_mode` |
| How should Claude work in channels with guests | `guest_policy` |
| Environment | `environment_id` |
| Model | `model` |
| Channel instructions | `instructions` |
| Enable Claude Tag in this channel | `enabled` |

The ticket is therefore about `reply_mode`. Either person can make the change: the owner on that page, or the developer through the API.